**Our office is in California, and Claude spend counters went to zero on the last afternoon of the month. Too early?**

That timing is expected, because the reset follows UTC and not your local clock. Claude Enterprise spend limits use a `monthly` period, and spend resets at 00:00 UTC on the first of each calendar month. `monthly` is the only period that the Spend Limits API supports, but write your code to treat `period` as an open set.

A zero has a second possible cause. `period_to_date_spend` counts from the start of the current period, and it might read `"0"` when the spend reading is temporarily unavailable. Treat the figure as informational, not transactional.